**When the request body decides: conditional sensitive actions in the Claude Admin API**

Most sensitive actions in a Claude Console organization can be recognized from the method and path. A sensitive action is an Admin API request that by default needs an access token with the `org:admin` scope. A few are defined by what the request carries or by the state of its target. Paths here start after `https://api.anthropic.com/v1/organizations`.

Take the two workspace endpoints, `POST /workspaces` and `POST /workspaces/{workspace_id}`. Including `external_key_id` sets the workspace's external key, and that is sensitive. Including `inference_data_privacy` sets the workspace's External Storage or human review, which is sensitive too. The second case is stricter in one respect: a Console Admin API key can't send it even after an admin turns on **Allow API keys to perform sensitive actions**, because that key belongs to no user or service account.

API keys follow a similar pattern. `POST /api_keys/{api_key_id}/enable` is plainly an enabling request, and `POST /api_keys/{api_key_id}` becomes one when it carries this value:

```json
{ "status": "active" }
```

Archiving depends on state. `POST /workspaces/{workspace_id}/archive` is a sensitive action when the workspace has External Storage attached.

The resources behind these settings carry no such condition. Creating an external key (`POST /external_keys`) or changing one (`POST /external_keys/{external_key_id}`) is sensitive. So is creating External Storage (`POST /external_storage`), changing it (`POST /external_storage/{external_storage_id}`) or activating it (`POST /external_storage/{external_storage_id}/activate`). A reviewer who checks only paths will catch those five requests and may miss the conditional ones.